After an afternoon spent isolating odd behavior, a hobbyist writing a chess commentary bot in Go believes the fault lies in the Anthropic Go SDK and not in the bot. He wants to check the documented signature first and then tell the maintainers, but he doesn't know where either step happens.

The Go package documentation is at `https://pkg.go.dev/github.com/anthropics/anthropic-sdk-go/v2`. The `/v2` suffix matches the module path for major version 2. If the behavior still looks wrong after reading it, the place to report it is the issue tracker of the SDK's GitHub repository, `github.com/anthropics/anthropic-sdk-go`, at `https://github.com/anthropics/anthropic-sdk-go/issues`. Feedback is welcome there, and the tracker isn't limited to defects: questions and suggestions are accepted as issues as well, so his idea for a convenience function can be filed in the same place.